`/status` and `claude doctor` help debug MCP policy conflicts in Claude Code managed settings. When an admin source (remote settings, an MDM or OS-level policy, or a managed settings file) sets `allowManagedMcpServersOnly` or an `allowedMcpServers` list, and that value isn't the one in force, both commands name the source and the key.

```text
claude doctor
```